Per-host network access is the model that Claude Managed Agents (beta) environments use: the environment decides which hosts the sandbox reaches and does not filter by operation. An allowed host therefore takes uploads too, such as `git push` or publishing a package, using whatever credential the command supplies. Go's module services, `proxy.golang.org` among them, are the exception and accept only some `GET` and `HEAD` requests. Prompt injection, meaning instructions planted in untrusted input such as repository files, fetched web content or third-party tool output, could exploit this access to copy files out.